**Q: Once Claude has picked a supplier in the StockPilot workshop, what form does the answer take, and what happens to it?**

The `supplier-selection` skill in Anthropic's anthropics/cwc-workshops repository has Claude return its pick as a JSON object with four fields. The skill's own example is:

```json
{"supplier_id": "SUP-03", "unit_price": 21.40, "lead_time_days": 7, "score": 0.81}
```

The `supplier_id` field identifies the chosen supplier, `unit_price` is that supplier's price per unit for the product, `lead_time_days` is its lead time, and `score` is the weighted ranking value computed from price, lead time and reliability. Claude then uses the returned `supplier_id` in the purchase order, which in this example would name `SUP-03`.